**Q: What does the threat-model skill do?**

The threat-model skill accompanies Anthropic's guide "Using LLMs to secure source code" (May 27, 2026) and walks through building a threat model in two steps. The bootstrap step derives a draft from your code, CVEs and git history. The interview step refines that draft by walking a system owner through Shostack's four questions: What are we building? What can go wrong? What are we doing about it? Did we do a good job? The skill's output is a `THREAT_MODEL.md` file. Two later steps of Anthropic's find-and-fix loop use that file: Discovery, where models look for vulnerabilities, and Triage, where findings are deduplicated, assigned severity and prioritized.